**Which MCP group owns OAuth questions**

Questions about token handling, client registration, scopes or OAuth flows in the Model Context Protocol (MCP) are authorization protocol mechanics. Their home is the Authorization Interest Group and its spawned Working Groups, not the Security Interest Group. Some issues do lie on the line between the two: SSRF in metadata discovery, audience mismatch and token confusion are boundary topics for the Authorization IG and the MCP Security IG.